**Organization sync for plugin marketplaces**

Organization sync is a way to distribute a Claude Code plugin marketplace through claude.ai, available on Team and Enterprise plans. It is set up in the **Marketplaces** tab or page in **Organization settings**. The sync reads the marketplace repository using the GitHub or GitLab connection that the organization has on claude.ai. As a result, the git credentials of individual users play no part. Its repository requirements are stricter than those of `/plugin marketplace add`.